# Three views of one bill: product, team and Claude Tag category

The legacy Claude Enterprise cost report, `GET /v1/organizations/analytics/cost_report`, fills a dimension's field only when that dimension is listed in `group_by[]`. It needs a Claude Enterprise plan and the `read:analytics` scope, and new integrations should prefer `GET /v1/organizations/analytics/cost`. Three dimensions show how differently the rows can behave.

**By `product`: which surface produced the cost.** Rows carry values including `chat`, `claude_code`, `cowork`, `office_agent`, `claude_in_chrome`, `claude_design`, `claude-tag`, `chat_cowork_unified`, `claude_meetings` and `science`. Work that Claude Security runs for the organization appears as `cc_security_autopatch`. Usage that can't be attributed to a known surface can have a null product, and some unattributed usage is labelled "other".

**By `rbac_group_id`: which team the cost is attributed to.** IDs use the tagged `rbac_group_...` spelling, and a returned ID can be passed back in the `rbac_group_ids[]` filter. These rows do not partition the bill. A user in two groups counts in full toward both, so the sum can exceed the organization total. Users in no group on that UTC day share one row with a null ID. The true total comes from the same query without `group_by[]`.

**By `claude_tag_category`: why Claude acted in Slack.** This dimension describes Claude Tag, the Slack product behind `claude-tag`. Spend is `engaged` when a person addressed Claude in a channel or thread, `proactive` when Claude responded unaddressed, `scheduled` when a scheduled routine ran, `monitoring` when Claude watched a channel it was asked to monitor, and `dm` for direct messages with Claude. Any usage that is not Claude Tag is null, and new categories may be added over time.